An error-checking dashboard in a financial model template is commonly on a tab called Checks, Audit or Validation, and driver assumptions and inputs on one called Assumptions, Inputs or Drivers. The three main statements also go by several names: IS, P&L or Income Statement; BS or Balance Sheet; and CF, CFS or Cash Flow. Claude gets this lookup from the 3-statement-model skill in Anthropic's anthropics/financial-services repository, since templates vary in how they name tabs.